Splitting a Go service into a setup script and a request handler, an engineer at a moving company has a list of settings and no idea which file each belongs in: approval rules, internet switches, the run's label, where it executes.

The minimal Claude Managed Agents pattern in the Go SDK divides them between two calls. The agent, the reusable definition made with `client.Beta.Agents.New`, carries the permission policy and the `web_fetch` / `web_search` switches inside the toolset in the `Tools` field of `anthropic.BetaAgentNewParams`. That goes in the setup script. The session, started with `client.Beta.Sessions.New`, takes `AsyncTools`, `Title` and `EnvironmentID` in `anthropic.BetaSessionNewParams`. That goes in the handler, next to the stored agent reference:

```go
EnvironmentID: environment.ID,
Title:         anthropic.String("Quote calculator fix"),
AsyncTools: anthropic.BetaManagedAgentsSessionAsyncToolsParamsUnion{
    OfEnabled: &anthropic.BetaManagedAgentsSessionAsyncToolsEnabledParams{},
},
```